**The record-only pass**

The record-only pass sends the preserved-thinking check's header in production with the `drop_block`/`error` field unset and logs the `thinking_mismatch_allowed` entries that come back. It locates history edits without changing what the model receives and is worth running before a `drop_block` replay. Its entries are a lower bound on what `drop_block` would remove. It works only where the check is not enforced by default; the 5.6 models, Claude Fable 5.2, Claude Mythos 5.2 and, on the Claude API, Vertex and Foundry, Claude Mythos 5.1 return a 400 instead.